To launch an artifact that is already installed as a desktop app, a Windows user can use its desktop shortcut or look in the Claude Apps folder of the Start menu. A Mac user can search Spotlight, use the Apps launcher, or browse from the home folder to Applications and then Claude Apps; Options > Keep in Dock on the icon's right-click menu pins it. Claude Desktop offers two routes of its own: File > Apps > the app > "Open" (File sits under ☰ on Windows) and "Open installed app" on the artifact. These locations belong to the beta Install as app feature.